When an assistant like Claude needs the tools and data of an application like Notion, Canva or Figma, each party contributes one half of the connection. The application exposes what it offers through a server, and the AI agent or chatbot builds a client that connects to it. Neither half is restricted to particular companies, because the standard is open-source and anyone may build either one. These halves are the MCP Server and MCP Client of the Model Context Protocol.